**I'm writing a parser for the Plugin installation settings list. What does each record contain, and what do the two timestamps mean?**

List Plugin Installation Settings, in the Plugins API for Claude Enterprise organizations, returns a `data` array of `PluginInstallationSetting` objects with six fields. `type` is always `plugin_installation_setting`, `plugin_id` identifies the Plugin, `target` says whose setting it is, and `installation_preference` is the setting that target holds. `created_at` marks when the target was first given a setting for this Plugin, while `updated_at` marks when its setting last changed.

```json
{
  "created_at": "2026-03-14T09:26:53.589793Z",
  "installation_preference": "auto_install",
  "plugin_id": "plugin_01JyHfbRkZvD1gW7oTqXc3Ne",
  "target": {
    "type": "organization"
  },
  "type": "plugin_installation_setting",
  "updated_at": "2026-03-14T09:26:53.589793Z"
}
```